**Looking for the team list in the wrong place**

Priyanka is debugging a multi-agent setup for a recipe platform. She has a thread record with plenty of detail about one agent, but she can't find the list of the other agents in the team, and she suspects that the response is cut off.

Nothing is missing. In Managed Agents (beta, Claude API), when a session thread's `agent` has `type: "agent"`, it is a snapshot of that single agent at thread creation time. It carries `id`, `version`, `name`, `description`, `model`, `system`, `tools`, `skills`, `mcp_servers` and `execution_identity`. The `description` and `system` values may be null.

The multiagent roster is not repeated on the thread. Priyanka must read it from `Session.agent`, the agent field of the session object. The thread's `session_id` tells her which session the thread belongs to.